A small studio is wiring its project-tracking assistant to an MCP server. The developer has noticed that most Anthropic tool types end in a date, so he is hunting for the newest dated string to paste in, and he cannot find one.

None exists for this tool. The MCP connector on the Claude API is a server tool, one that runs on Anthropic's infrastructure, and its `type` is simply `mcp_toolset`. The version travels in the `anthropic-beta` header instead of in the type string.

A beta header is required, and it must be one that his platform accepts. The values are `mcp-client-2026-11-21`, `mcp-client-2026-09-15` and `mcp-client-2025-11-20`. If his platform accepts the first, he sends:

```
anthropic-beta: mcp-client-2026-11-21
```

To move between MCP connector versions later, he edits that header and leaves `mcp_toolset` unchanged.